**Our gateway passes client headers straight through. Does that matter for EFS on Google Cloud?**

*We proxy customer calls to Claude and forward whatever headers they send. Anything to watch for?*

One header needs handling: `anthropic-user-profile-id`. With Enterprise Frontier Safeguards (EFS, in beta) on Claude Models on Google Cloud (Google managed), each end customer has a user profile, and this header carries that profile's ID (prefix `uprof_`) on every request you make for them. If your platform forwards end customers' headers, overwrite this one with the correct profile ID.

SDK users don't build the header by hand, because the SDK sets it from a parameter. In the Python SDK that parameter is `user_profile_id` on `client.messages.create`. Per-customer profiles allow an issue with one end customer to be isolated from the others.